Part 1 of the cold-start interview in Anthropic's legal-clinic plugin is titled "The clinic" and collects more than practice area. On the clinic itself, it asks the supervising professor for the clinic's name and school, the number of students this semester, roughly how many cases are active at a time, and how many professors or attorneys supervise. On the clients, it asks about typical situations, languages spoken beyond English, and common referral sources such as legal aid, a court self-help center or community organizations.